Rosa runs a six-person landscaping company. Her crew lead keeps telling her that AI could take some of the office work off her plate, but the material she finds online seems written for software engineers or large corporations. She wants a starting point that speaks to someone who owns and operates a small firm.

Claude Academy has a course built for that audience, titled "AI Fluency for small businesses". It is aimed at small business owners who want to bring AI tools into their business operations. The opening lesson includes a 4-minute video that introduces the course, explains why AI Fluency is important for small business owners, and previews the rest of the program. Rosa can watch that video first to see what the course covers, then practice by working directly with a language model such as Claude, Anthropic's AI assistant.